A Developer API key is the secret that lets your code call Claude through the Claude API. You create one in the Claude Console, the web interface at platform.claude.com. Because the key is a secret, it belongs somewhere safe, such as a secrets manager. The Claude SDK and the CLI pick it up from the `ANTHROPIC_API_KEY` environment variable once that variable is set.